Before his managed agent could edit recipe files on a publisher's own server, a freelance developer began writing file-reading and search tools from scratch. That work is unnecessary in Python.

The Anthropic Python SDK ships the standard `agent_toolset_20260401` implementations, `bash`, `read`, `write`, `edit`, `glob` and `grep`, in `anthropic.lib.tools.agent_toolset`. The same module holds `AgentToolContext`, which covers the working directory and skills. Given such a context `env`, the beta function `beta_agent_toolset_20260401(env)` returns a plain `list[BetaAsyncFunctionTool]`, so ordinary list operations customize it:

```python
from anthropic.lib.tools import beta_async_tool
from anthropic.lib.tools.agent_toolset import beta_agent_toolset_20260401


@beta_async_tool
async def deploy(target: str) -> str:
    ...


tools = [*beta_agent_toolset_20260401(env), deploy]
tools = [t for t in beta_agent_toolset_20260401(env) if t.name != "bash"]
```

The first assignment adds a custom tool and the second removes `bash`. Since his agent only touches files, he picks the filtered version and passes it to the self-hosted worker.